A student teacher in his first placement has been told that his lessons should be built around inquiry, and he wants to know what stages that involves. The social studies reference of the `k12-lesson-plan-creation` skill, in the GitHub repository anthropics/k12-teacher-skills, has lessons follow the C3 Framework inquiry arc and describes it in four parts.

First comes developing compelling and supporting questions, which sparks curiosity and drives a unit. Second is applying disciplinary concepts and tools, drawn from civics, economics, geography and history. Third is evaluating sources and using evidence, which the reference ties to disciplinary literacy and critical thinking. Fourth is communicating conclusions and taking informed action, described as civic application. A lesson plan from the skill also states its own C3 focus in plain words near the top, for example "C3: evaluating sources and using evidence".